An IT administrator at a logistics firm keeps a spreadsheet of the teams set up in the company's Claude organization. She updates it by hand, and it is always a few weeks stale. She wants a script to fetch the current set instead.

The Claude API has an endpoint for this, List Compliance Groups. It is a `GET` request to `/v1/compliance/groups`, at the full URL `https://api.anthropic.com/v1/compliance/groups`, and it returns a list of groups in the response's `data` array. Each entry carries an identifier, name, description, role IDs, how the group was created, and timestamps.

```bash
curl https://api.anthropic.com/v1/compliance/groups \
    -H 'anthropic-version: 2026-10-21' \
    -H "Authorization: Bearer $ANTHROPIC_COMPLIANCE_API_KEY"
```

Her script can write the entries of `data` into the spreadsheet. When `has_more` is `true`, more groups remain to be fetched.